An unsupported beta header error on Vertex AI was the reason Claude Code 2.1.119, released April 23, 2026, switched tool search off by default for that platform. The feature was not removed. Anyone running Claude Code through Vertex AI who still wanted tool search could turn it on explicitly, and the opt-in for that was `ENABLE_TOOL_SEARCH`.